The `/law-student:bar-prep-questions` skill belongs to the law-student plugin in Anthropic's claude-for-legal GitHub repository. Its MBE mode drills multiple-choice bar questions (MBE stands for Multistate Bar Examination). After each question, the skill tells Claude to show the correct answer, justify it through the rule and its application, explain for every wrong choice which rule it tests and why it is wrong on these facts, and finish with a one-line takeaway:

```markdown
**Correct: C**

**Why C:** [the rule + application]

**Why not A:** [what rule it's testing and why it's wrong here]
**Why not B:** [same]
**Why not D:** [same]

**Rule to remember:** [the one-line takeaway]
```